**Adding your own rules without losing Claude Code's prompt**

A rule such as "always include docstrings and type hints" can be added to a Claude Agent SDK agent with nothing removed from Claude Code's system prompt. Keep the `claude_code` preset, which retains its built-in functionality, and put the extra text in the preset's `append` property.

Python, inside `ClaudeAgentOptions`:

```python
system_prompt={"type": "preset", "preset": "claude_code", "append": "Always include detailed docstrings and type hints in Python code."}
```

TypeScript, inside the `options` of `query()`:

```typescript
systemPrompt: { type: "preset", preset: "claude_code", append: "Always include detailed docstrings and type hints in Python code." }
```